**Q: How does reg-gap-analysis know what our company is doing with AI today? It must get the "before" picture from somewhere.**

It loads the current state from the practice profile of the ai-governance-legal plugin (anthropics/claude-for-legal), stored at `~/.claude/plugins/config/claude-for-legal/ai-governance-legal/CLAUDE.md`. The skill has Claude read five sections of that file:

- `## Regulatory footprint` shows what already applies.
- `## Use case registry` shows what AI is actually running, and under what conditions.
- `## AI policy commitments` shows what has been publicly or contractually committed to.
- `## Vendor AI governance` shows what vendor positions are in place.
- `## Impact assessment house style` shows what assessment practices exist.

Together these five make up the posture that a new regulation is compared against.